A veterinary clinic note-taker plans a second edition for large hospital groups. Its product manager wants a new Anthropic registration for it and expects existing clinics, which already pay for their own Claude usage, to carry over.

They won't carry over. The product uses Linked billing, in beta on the Claude API, where customers pay for Claude usage through their own Claude organization. A clinic that links creates a connection to one specific OAuth app, the product's registration in the Claude Console. That connection works only with the app the clinic linked, so a second production app can't use it.

Anthropic's guidance is to keep Linked billing on one production app for as long as the product offers it. The team should keep the existing app. Registering a separate app for testing is still allowed, and that app has its own connections.